Users of Dmitri's internal knowledge server mostly search, sometimes open a document and occasionally fetch a prompt. He has been running three separate load tests, and none of them resembles a normal workday.

The MCP Inspector's `--load-scenario <file>` runs a weighted mix of `tools/call`, `resources/read` and `prompts/get` steps over the same connections and bounds, which models real traffic better than one tool with fixed arguments:

```bash
mcp-inspector --cli <server> --method tools/call \
  --load --load-scenario scenario.json --load-duration 30 --load-concurrency 20
```

The JSON file lists the steps and their weights. Since the steps say what to call, `--load-scenario` replaces `--tool-name`, `--tool-arg`, `--tool-args-json` and `--tool-metadata`, and combining it with any of them is refused. Dmitri must still pass `--method tools/call`, even with resource and prompt steps in the mix, because it selects the load mode.